**A conversation about a company-wide analytics Skill**

Two engineers are planning an Agent Skill that helps Claude query BigQuery for four departments.

**Dana:** My draft puts every schema in `SKILL.md`, the main instruction file.

**Ravi:** Then a pipeline question drags finance and marketing data into context. When a Skill spans several domains, organize it by domain. Anthropic's `bigquery-skill/` has a `reference/` folder with four files.

**Dana:** Split how?

**Ravi:** `finance.md` takes revenue and billing metrics, and `sales.md` takes opportunities and pipeline. `product.md` has API usage and features, and `marketing.md` has campaigns and attribution. Claude reads just the relevant one, which holds token usage down and keeps context focused.

**Dana:** What remains in `SKILL.md`?

**Ravi:** Overview and navigation. List the files under "Available datasets", one line per domain:

```markdown
**Sales**: Opportunities, pipeline, accounts → See [reference/sales.md](reference/sales.md)
```

You can add a "Quick search" section with grep commands for locating particular metrics, for instance `grep -i "pipeline" reference/sales.md` or `grep -i "api usage" reference/product.md`.

**Dana:** The finance file will be several hundred lines.

**Ravi:** Past 100 lines, open it with a table of contents. Anthropic's model for that is a file titled `# API Reference`. A `## Contents` bullet list comes next, naming authentication and setup, core methods, advanced features, error handling patterns and code examples. After the list come `##` sections carrying the same names. Yours would list finance topics in that shape.